Support tickets are arriving at a small online-tutoring company: its Zoom app worked right after schools installed it, then calls began failing later. Kenji, the on-call engineer, suspects the saved credentials ran out.

The `getValidToken(accountId)` pattern in the Zoom plugin's Marketplace Publishing & ISV Guide checks expiry before handing out an OAuth access token:

```javascript
async function getValidToken(accountId) {
  const installation = await db.query(
    'SELECT * FROM zoom_installations WHERE account_id = $1',
    [accountId]
  );
  if (!installation) {
    throw new Error('Account not installed');
  }
  if (new Date(installation.token_expires_at) < new Date()) {
    const newTokens = await refreshTokens(installation.refresh_token);
    await db.query(`
      UPDATE zoom_installations 
      SET access_token = $1, refresh_token = $2, token_expires_at = $3
      WHERE account_id = $4
    `, [
      newTokens.access_token,
      newTokens.refresh_token,
      new Date(Date.now() + newTokens.expires_in * 1000),
      accountId
    ]);
    return newTokens.access_token;
  }
  return installation.access_token;
}
```

It loads the customer's installation and throws "Account not installed" if none exists. An unexpired token is returned as stored. When `token_expires_at` is in the past, it refreshes with the stored refresh token and saves the new access token, new refresh token and new expiry before returning the new access token.